Priya, an analyst at a small investment club, has Claude Haiku 5.5 pull figures from quarterly PDF statements and Claude Opus 5.5 write the summary. She also asks Opus for chart code, then copies it by hand into a new notebook cell every time.

The Claude Cookbook recipe "Using Haiku as a sub-agent," published March 13, 2024, automates that last move in Python. Its final step, Step 7, takes the response generated by Claude Opus 5.5 (`claude-opus-5-5`) and does three things in order. It extracts the code written for matplotlib, a Python plotting library, then prints the remaining non-code part, and then executes the code, if any was found, to visualize the trend.

The recipe runs that code with Python's `exec` only as a demonstration. Production use calls for a sandboxed environment, meaning one isolated from the rest of the system.